Step one for a customer applying to Anthropic for Enterprise Frontier Safeguards (EFS) is making sure that a user profile exists on Claude Platform. A platform creates one only if the customer has none, and it uses a pair of profiles for a customer that in turn serves Claude to its own customers. The new profile takes the value `application` in the field called `access_type`, which the CLI exposes as `--access-type`, C# and Go as `AccessType`, and Java and PHP as `accessType`.